**Can my Rust `main` stay synchronous when it calls Claude?**

*I planned a plain `fn main()` that passes the API call a string. Will that do for a raw-schema request?*

The pattern for the Claude Rust SDK is asynchronous: `main` is an `async fn` under `#[tokio::main]` that returns `anthropic::Result<()>`. The client comes from `Client::from_env()?`, and your string becomes a user turn through `MessageParam::user(prompt)`. You import `anthropic::Client`, the request types in `anthropic::types::messages`, and `serde_json::{Value, json}`.

```rust
use anthropic::{
    Client,
    types::messages::{JsonOutputFormat, MessageCreateParams, MessageParam, Model, OutputConfig},
};
use serde_json::{Value, json};

#[tokio::main]
async fn main() -> anthropic::Result<()> {
    let client = Client::from_env()?;
    let format = JsonOutputFormat::new(json!({
        "type": "object",
        "properties": { "name": { "type": "string" } },
        "required": ["name"],
        "additionalProperties": false,
    }));
    let prompt = "Extract the name: John Smith wants a demo.";
    let params = MessageCreateParams::builder()
        .model(Model::ClaudeOpus5_6)
        .max_tokens(1024)
        .messages([MessageParam::user(prompt)])
        .output_config(OutputConfig::new().format(format))
        .build();
    let response = client.messages().create(params).await?;
    let contact: Value = response.parse_output()?;
    println!("{contact:#}");
    Ok(())
}
```